**A missing Tenant ID in the Microsoft 365 connector configuration**

Leaving the Tenant ID out of the configuration breaks sign-in when an organization sets up Anthropic's remote Microsoft 365 connector for Claude Desktop on 3P. The Tenant ID is the organization's Directory (tenant) ID in Microsoft Entra, and in the `m365` entry of `managedMcpServers` it is the `tenantId` value inside `oauth`:

```json
"tenantId": "DIRECTORY_TENANT_ID"
```

Supplying the organization's actual ID in the configuration resolves the problem. Administrators can recognize this omission by its error code, `AADSTS50194`, labeled multi-tenant required.